For a 3D-printing shop's quoting tool, a developer has written a script that copies instruction files to a workshop PC, relays each command the model asks for, and sends back the output. It breaks often.

Claude Managed Agents (beta) provides this loop through a `self_hosted` environment, which acts as a work queue. You run an environment worker, a process on your own machine that serves the queue:

1. Creating a session that targets the environment makes Anthropic enqueue it as a work item.
2. The worker claims the item, then downloads the agent's skills and the session's memory stores.
3. Claude requests tool calls, and the worker runs each one locally and posts the result back.

Claude runs on Anthropic's side throughout. Anthropic also stores the skills and memory stores, and the workshop PC holds only a copy for the session. With no worker connected, a session stays queued instead of failing.